Open, loop, collect: streaming a reply end to end with the Claude API Rust SDK takes three stages. Stage one opens a stream that assembles the message as it goes. Stage two walks through the events and prints each new piece of text. Stage three obtains the whole message. The calls behind them are `create_stream(params).accumulate()`, then `try_next()` with `text_delta()`, then `final_message()`.

```rust
use std::io::Write;

// Open
let mut stream = client.messages().create_stream(params).accumulate().await?;
// Loop
while let Some(event) = stream.try_next().await? {
    if let Some(text) = event.text_delta() {
        print!("{text}");
        std::io::stdout().flush()?;
    }
}
// Collect
let message = stream.final_message().await?;
```